**The "lost-in-the-middle" problem**

Models historically struggled to give equal attention to every part of a long context, an issue known as "lost-in-the-middle." Significantly improved context awareness in modern AI models helps address it, and Claude 4.x is included among those models. That assessment is Anthropic's, stated in its November 10, 2025 guide "Best practices for prompt engineering for 2026."